**Create Federation Issuer and List Federation Issuers**

Create Federation Issuer and List Federation Issuers are two operations in the Claude platform's beta organization API that share one path and differ by HTTP method. Create uses **POST**, and List uses **GET**.

```
POST /v1/organizations/federation_issuers   (Create Federation Issuer)
GET  /v1/organizations/federation_issuers   (List Federation Issuers)
```

Neither path contains an issuer ID. Both operations require an OAuth access token with the `org:admin` scope, and neither accepts Admin API keys.